**Q: What should I have decided about skills and agents before the design phase of /plugin-dev:create-plugin?**

Phase 3 of this plugin-dev command lists the points Claude should check. For a skill, they are what triggers it, what knowledge it provides and how detailed it is. A user-invoked skill adds three more: its arguments, its tools, and whether it is interactive or automated. For an agent, the points are whether it triggers proactively or reactively, which tools it needs and what its output format is. Sample questions in the command include "What specific user queries should trigger this skill?" and "What tools does it need (Read, Write, Bash, etc.)?"